"Redesign roles for human-agent work" is among the six best practices in Anthropic's guide "The AI investment firm." The guide reports that leading firms do three things under this heading. They expand existing roles, they add new roles such as skill authors, eval owners and agent operators, and they rethink how junior staff learn the job. Skills here are instructions Claude follows, and evals are scored tests of an agent.